Twelve teams contribute plugins to one shared collection, and Rafael wants each problem sent to the right owner, with the plugins that would be left out handled first.

The report from Validate Plugin Marketplace Archive, part of the Plugins API for Claude Enterprise organizations, separates the two kinds. `plugin_errors` holds one entry per plugin that a synchronization into claude.ai would skip entirely. `plugin_warnings` holds one entry per plugin with warnings, made of `name` and a `warnings` array. Both lists are keyed by the plugin's name in `marketplace.json`, so Rafael can match names to teams.

```json
"plugin_warnings": [
  {
    "name": "name",
    "warnings": [
      {
        "error_code": "marketplace_sync_zipball_symlink_dangling",
        "message": "message"
      }
    ]
  }
]
```

Skipped plugins make the report's `valid` field false, while warnings do not.